# Code review: moving a Python extraction job off the structured outputs beta

The job uses the Anthropic Python SDK, just upgraded to v1.0, with Claude Opus 5.6. It uses JSON outputs, which make Claude reply with JSON that follows a schema. `ContactInfo` is a Pydantic model, and `schema_dict` is a plain dictionary holding a JSON schema.

```python
# Call A
client.messages.parse(
    model="claude-opus-5-6",
    max_tokens=1024,
    messages=messages,
    output_format=ContactInfo,
)

# Call B
client.messages.parse(
    model="claude-opus-5-6",
    max_tokens=1024,
    messages=messages,
    output_format=schema_dict,
)
```

**Call A: approved as written.** A Pydantic model is still accepted as `output_format` by both `parse()` and `stream()`. The SDK puts it on the request as `output_config`, so no beta header is involved.

**Call B: change required.** In SDK v1.0 and later, a dictionary in `output_format` raises a `TypeError`. Supply this schema through `output_config` instead.

**On the naming.** The SDK argument in call A shares its name with the API's own `output_format` field, and that API field is deprecated. Its replacement is `output_config.format`, which works without a beta header. Any service that still sends the old field directly to the API must include the `structured-outputs-2025-11-13` beta header, or it gets a 400 error.

**Follow-up suggestions.** The job handles many emails, and structured outputs are compatible with batch processing, which runs them at scale for a 50 percent discount. Token counting is also compatible and can size the requests without compiling the schema. Streaming is supported as well, if a later version needs to receive output in pieces.